The Privacy Counsel Plugin (`privacy-legal`) in Anthropic's claude-for-legal repository takes the format of each generated privacy impact assessment (PIA) from the seed PIA, which is the reference PIA a team supplies during setup. When no seed PIA was provided, the plugin falls back on a generic structure. The fix is to run setup again and supply a reference PIA this time:

```
/privacy-legal:cold-start-interview
```